A solutions architect named Hana is drawing boxes on a whiteboard for a chat product that answers questions about GitHub repositories. She has a box for her team's server and a box for the program that supplies GitHub tools, and she is unsure whether the piece that talks to that program needs a third, standalone box. In a typical Model Context Protocol (MCP) architecture, that piece is the MCP client, and it is drawn inside the application's own server. The program supplying the tools is the MCP server, here an MCP server for GitHub. The arrow between the two points both ways: the client sends requests such as ListToolsRequest or CallToolRequest, and the MCP server sends results back. Hana therefore places the client within her server's box and connects it to the GitHub MCP server.